**We have two telemetry destinations in the Claude API that both cover our production workspace. If I delete one, does that workspace stop exporting spans altogether? I'd assumed deleting cuts off every workspace on its list.**

No, the workspace keeps exporting. When you delete a destination with the Claude API's Delete a Telemetry Destination endpoint, `DELETE /v1/organizations/telemetry_destinations/{destination_id}`, the API stops sending spans to that one destination. The spans of the workspaces it covered still go to any other destinations that cover those workspaces. In your setup, the second destination covers production, so it continues to receive production's spans after the first is removed. The deleted destination's own workspace list goes away with it, and the deletion can't be reversed.